**Q: I heard Anthropic launched something for people who build Claude extensions in late September 2026. What was it?**

On September 25, 2026, Anthropic announced a new developer portal called the directory submission portal. It is where developers submit plugins to the Claude directory. A plugin is a package of MCP connectors, Agent Skills, or both.

The portal covers three jobs. Developers use it to submit a plugin, to track that plugin as it moves through review, and to see usage analytics once the plugin is live. Anthropic noted that millions of people connect Claude to their apps, work tools, and data every day, and said it was making it easier for developers to reach them.